**`Failed to parse managed config` and `was not applied`**

`Failed to parse managed config` and `was not applied` are two messages that can appear in a `sessionStatusLine` entry of `main.log` in Claude Desktop on third-party (3P). Either one means that Claude Desktop rejected the whole `sessionStatusLine` key, the setting that names the program whose first printed line shows above the message box. A `Failed to parse` entry states what is wrong. Restart Claude Desktop after fixing the key, since it doesn't log every failure of the same kind.